**Controlling how much Claude thinks**

With adaptive thinking, Claude decides how much reasoning a request needs before it answers. Developers influence that decision mainly through effort, a setting that affects both how readily Claude starts thinking and how deeply it pursues a problem. Shallow answers are the signal to increase effort. Routine requests that are too slow or too expensive are the signal to decrease it. For an exception that lasts one turn, such as a single difficult question among easy ones, the prompt itself can steer the thinking.

The two products expose thinking differently. The Messages API has a `thinking` parameter, for example `{"type": "adaptive"}`. Managed Agents has no such field on an agent: thinking can't be switched off there, and effort, set on the agent's model, is the way to tune it. Managed Agents sessions report thinking with the textless `agent.thinking` event.

Two other approaches are special cases. Extended thinking gave Claude a fixed token budget for reasoning. It is deprecated and belongs to earlier Claude models. Turning thinking off entirely is permitted on only a few models, and reducing effort is the preferred thing to try first.

Switching the thinking type has a side effect of its own. If the type changes from one request to the next, messages held in the prompt cache miss. An application that alternates between `"adaptive"` and `"disabled"` within a conversation would therefore lose cache hits on its cached messages.